Work inside a project in Claude Desktop on 3P always carries the same cost labels as the project, and users can't give it different ones. These labels are usage tags, a beta feature available from Claude Desktop 18.57950.1, which administrators define and users fill in. A user sets the project's values while creating the project, and can also fill them in on the project's page, in the section named **Tags**.